Looking up how to set a timeout in the beta Rust SDK for the Claude API leads to the web page `https://platform.claude.com/docs/en/cli-sdks-libraries/sdks/rust.md`. Checking whether a method exists, or reading a full working program, can be done locally after the `anthropic` crate has been installed. Open the crate's source under `~/.cargo/registry/src/`, where full programs are in the `examples/` directory and all methods are enumerated in `api.md`.